**Example questions for Ironclad Contracts**

The Ironclad Contracts listing in the Claude marketplace illustrates its plain-language search with two sample requests. One is "which MSAs are expiring in the next 90 days", which picks out a type of contract (master service agreements) by a window of expiry dates. The other is "show me vendor agreements with termination for convenience clauses", which picks out contracts by a clause they contain. Both are phrased as a person would ask Claude.